**Just installed the Claude app on my Android phone and signed in. Where do my Claude Code sessions show up? All I see is a row of little icons.**

They're under the **Code** tab in the app's navigation, on both Android and iOS. When the tabs appear as icons without labels, look for the square that has `< >` inside it, and tap that. If you want to begin something fresh instead of returning to existing work, open claude.ai/code/new on your phone, and a new Code session starts in the Claude app. Should the Code tab be absent altogether, your plan or organization may not include these features.